Nadia works in accounts at a company on Claude's Team plan. She has an expense add-on in Cowork and wants it to reach the finance system under her own login, but she can't tell where to sign in or whether someone else must act first.

The place to look is the Claude plugin's **Connectors** tab. On claude.ai and in Cowork, a remote MCP server that the plugin references in its `.mcp.json` file is listed on that tab. There the user adds or connects it and signs in through the server's OAuth flow.

Her plan changes the order of steps. On Team and Enterprise plans, an Owner adds the connector for the organization, and members then connect with their own account. Nadia asks an Owner to add the connector first, and afterwards she connects it and signs in as herself.